**How Claude's voice mode picks its language**

Voice mode, the spoken-conversation feature of the Claude apps, may start in the device's language until the user chooses a voice language. Once a voice language has been chosen, changing the app's display language leaves that choice as it is. The user can also ask Claude to switch languages during a voice conversation. Voice languages other than English are in beta.